Thinking block compatibility between Claude Opus 5 and Claude Fable 5.2 runs in one direction. Claude Fable 5.2 reads blocks from Claude Opus 5, so earlier reasoning survives a move from `claude-opus-5` to `claude-fable-5-2`. Claude Opus 5 can't read blocks from Claude Fable 5.2. On a move that way, the API removes them before they reach the model, the request still succeeds, and the removed blocks aren't billed.